A consulting firm's internal assistant has two requests in its backlog. Staff want it to work with slide decks and spreadsheets, and partners want it to follow the firm's own process for client kickoff reports.

Agent Skills, which are folders of instructions, scripts, and resources that Claude loads dynamically, came in two kinds at their October 16, 2025 launch as the `skills-2025-10-02` beta. Anthropic-managed Skills are prebuilt for PowerPoint (.pptx), Excel (.xlsx), Word (.docx), and PDF files, so the decks and spreadsheets need no Skill written by the firm. Custom Skills package domain expertise and organizational workflows, which describes the kickoff process. The developer uploads a Custom Skill through the Skills API, at the `/v1/skills` endpoints. Both kinds need the code execution tool enabled.